`o-xxxxxxxxxx` is a placeholder for Anthropic's AWS organization ID. It appears in the copies of the Amazon S3 CloudFormation template and Terraform file that Anthropic's documentation publishes for Enterprise Frontier Safeguards (EFS). A setup built from these copies fails **Test setup** in the Claude Console. Both files have headers that explain how to deploy, but you should neither deploy the copies nor copy a trust policy from them.